**Test plan: fixtures for a Managed Agents workflow event handler**

A workflow run in Claude Managed Agents (beta header `managed-agents-2026-04-01`) is the execution of a program that an agent wrote to run other agents. The fixtures below are raw JSON for testing a client that follows runs.

**1. Opening event.** `workflow_run.created` supplies the `wrun_` ID, a `name`, a `description` and `phases`. Include a phase whose description is `null`.

```json
{"type": "workflow_run.created", "id": "sevt_01abc...",
 "workflow_run_id": "wrun_01J8XkN5uT3vHpLqRfWdY2",
 "name": "Find change-of-control clauses",
 "description": "Reads each contract and lists those that have the clause.",
 "phases": [{"id": "wrph_01Kd3b7c9", "name": "Reconcile the findings", "description": null}],
 "processed_at": "2026-10-09T14:01:45Z"}
```

**2. Unlisted phase.** Send a `workflow_run.phase_started` whose `workflow_run_phase_id` is `wrph_01Kd3a1f3`, which fixture 1 doesn't list. The value is normally an `id` from `phases`, but the API doesn't guarantee that, so the lookup must not crash. Assert also that progress comes from phase events alone, since nothing ties a thread to a phase.

**3. Thread inside and outside the run.** Send one `session.thread_created` with the run's `workflow_run_id` and one with `null`. Only the first belongs to the run.

**4. Endings.** Vary `result` on `workflow_run.status_ended`, the run's final event:

| `result` | Expected handling |
| --- | --- |
| `{"type": "completed"}` | Workflow finished running |
| `{"type": "error", "error": {"type": "timeout_error", "message": "..."}}` | Error; `message` may be logged |
| `error` result with an `error.type` the client has never seen | Still an error |
| A `result.type` the client has never seen | Ended in some other way |

All four rows must close the run in the client's records.